To make a self-hosted Claude Managed Agents server log more or less, move its minimum log level. Four levels exist: `debug`, `info`, `warn`, and `error`. Whichever you choose becomes the lowest one written, through `logging.level` or the variable `CMA_LOGGING__LEVEL`; it is `info` until changed. The output format is a separate choice between `text`, the default, and `json`, made with `logging.format` or `CMA_LOGGING__FORMAT`.